An audiobook publisher's agent narrates chapters as slow jobs. Whenever a pause ends, the code sends `claude-opus-5-6` the word "done", whether a chapter finished or the clock merely ran out.

For async tools on the Claude Messages API, Anthropic recommends wording that tells Claude how the wait ended. Put it in the `content` of the `tool_result` that answers the `wait` call:

| The same message | `content` |
| --- | --- |
| Carries a late result, running or final | `A result arrived.` |
| Carries none while a call is still running | `No news. The wait ended after {seconds} seconds.` |

A late result is a further `tool_result` for an earlier call. Replace `{seconds}` with the whole seconds the call was held, or `0` if it was answered without a hold. After a 90-second hold with nothing new, send `No news. The wait ended after 90 seconds.` The API doesn't check this text.